Looking up the personal preferences of a few specific members through the Claude Compliance API takes two steps. First, enumerate user IDs with `GET /v1/compliance/organizations/{org_uuid}/users`. Then pass up to 10 of them per request in the `user_ids[]` query parameter of the beta endpoint `GET /v1/compliance/organizations/{org_uuid}/user_preferences`. IDs of people who are not current members produce no match, and a request without the filter covers all eligible members.